# Decision guide: placing a variable in a Zoom Cobrowse SDK configuration

A Zoom Cobrowse SDK project can contain variable names beyond its two required `.env` keys. The Zoom plugin for Claude (`partner-built/zoom-plugin` in the `anthropics/knowledge-work-plugins` repository) covers these names in the environment variables reference of its Cobrowse SDK skill. Three questions sort them.

**Does the integration need a regional or tenant endpoint?**
If so, set `COBROWSE_BASE_URL` in the `.env` file. This standard key overrides the SDK endpoint for a region or tenant, and the reference says its value is found in the Cobrowse SDK documentation or in the tenant provisioning details. The key is marked optional, so a project that needs no override can leave it out.

**Is the variable `ZOOM_COBROWSE_SESSION_TOKEN`?**
Treat it as a runtime-only value. The reference lists it under that heading, apart from the standard `.env` keys. Where an implementation mints (generates) short-lived tokens, the plugin's advice is that memory or cache is the only place to store them.

**Is the variable named `SDK_KEY` or `SDK_SECRET`?**
These are aliases that some samples use. `SDK_KEY` corresponds to the standard `ZOOM_SDK_KEY`, and `SDK_SECRET` corresponds to the standard `ZOOM_SDK_SECRET`. The reference advises normalizing such names internally, which means bringing the different spellings to one consistent form inside the project.

| Name found | What it is | Action |
| --- | --- | --- |
| `COBROWSE_BASE_URL` | Optional standard `.env` key | Set it for a regional or tenant endpoint override |
| `ZOOM_COBROWSE_SESSION_TOKEN` | Runtime-only value | Hold minted short-lived tokens in memory or cache only |
| `SDK_KEY`, `SDK_SECRET` | Aliases in some samples | Normalize internally |